Getting the best return on ad spend was the goal when one Claude customer applied machine learning to allocate budgets dynamically across platforms and to adapt content. This was the second stage of development at Advolve, which had started with creative assets. According to co-founder João Sobreira, the expansion automated the whole cross-platform campaign process, covering configuration, deployment and optimization.